On release day, a busy platform team has Claude working on many things at once. Ravi notices that the afternoon changelog job never started, and he begins rereading its prompt for mistakes.

The job is a Claude Code cloud scheduled task, a saved configuration that runs automatically in the cloud (research preview). Under **History**, Ravi finds "This didn't run", the run's time, and then "Your organization was at its limit for tasks Claude can work on at the same time." The personal version reads "You were at the limit for tasks Claude can work on at the same time."

Neither message calls for a change to the task. Ravi can click **Run now** later or wait for the next run.

Warnings under **History** that begin with "The last run" or "This didn't run" clear once a later run starts.